**I've worked on plenty of open-source projects, and usually the conduct rules reach beyond issues and PRs. Am I right that the same goes for anthropics/claude-for-financial-advisors, say if someone is speaking for the project in public?**

You are right. The Code of Conduct for Anthropic's anthropics/claude-for-financial-advisors repository, home of the Claude for Financial Advisors plugin, covers all project spaces. It names issues, pull requests and discussions, then extends to "any other communication channels associated with this project." A second clause takes it outside those spaces: the Code also applies when an individual is representing the project in public spaces. The condition in that clause is representation, so it concerns a person who is acting on the project's behalf in public.